A developer at an architecture firm maintains a script that keeps Claude's instructions, repositories and plugins in line with a config file. Some edits fail with `400`, though the same request shape works elsewhere, and she keeps hunting for a typo.

These may be Bundle errors from the Claude Tag API, which is in beta for Claude Enterprise organizations only. They have status `400` and arise from a request to change a Bundle's instructions, repositories, plugins, credentials, or domain entries. Check `error.details.error_code` for one of four codes:

- `bundle_on_call`: the Bundle belongs to the on-call setup, so change it in claude.ai.
- `bundle_attachment_not_supported`: the Bundle has an attachment the API doesn't support editing.
- `cmek_operation_unsupported`: the organization uses customer-managed encryption keys (CMEK).
- `cmek_not_ruled_out`: it uses CMEK, is approved for it, or Anthropic can't rule it out.

For both CMEK codes, the Anthropic account team can say what the organization can change.